**How Claude Code obtains an access token for Azure AI services**

An access token for Azure AI services comes to Claude Code in the terminal from Microsoft, through the host `login.microsoftonline.com`. Two of the values that Claude Code submits there identify the organization's setup: the **Entra ID tenant ID** and the **Entra ID client ID**. The rest belong to the developer's sign-in, namely a refresh token and either an authorization code or a device code. The Enterprise Admin Console feature behind this exchange is in-app Entra ID sign-in, and the description applies to Claude Code 2.1.345 and later.